**We're running a product demo over Zoom and I'd like people to sign up beforehand, without me having to approve each person by hand. How would I set that up through the API?**

Create a scheduled meeting (`type: 2`) and turn on registration in its `settings`. According to the meeting lifecycle example in the Zoom plugin, found under `partner-built/zoom-plugin` in Anthropic's knowledge-work-plugins repository, `approval_type: 0` gives automatic approval and `registration_type: 1` means that attendees register once. The sample also sets `meeting_authentication: false`.

```javascript
const meetingWithRegistration = {
  topic: 'Product Demo',
  type: 2,
  start_time: '2025-03-15T14:00:00Z',
  duration: 60,
  settings: {
    approval_type: 0,  // Automatic approval
    registration_type: 1,  // Attendees register once
    meeting_authentication: false
  }
};
```

The example posts this object as JSON to `https://api.zoom.us/v2/users/me/meetings` with a bearer access token.